**Starter YAML for an EKS ServiceAccount and Pod that federate to Claude?**

*Kubernetes is new to me, so please say how the pieces connect.*

Anthropic's example for Workload Identity Federation uses two manifests in namespace `inference`. The Pod's `env` block is omitted here:

```yaml
apiVersion: v1
kind: ServiceAccount
metadata:
  name: inference-worker
  namespace: inference
  annotations:
    eks.amazonaws.com/role-arn: arn:aws:iam::123456789012:role/inference-worker
```

```yaml
apiVersion: v1
kind: Pod
metadata:
  name: inference-worker
  namespace: inference
spec:
  serviceAccountName: inference-worker
  volumes:
    - name: anthropic-token
      projected:
        sources:
          - serviceAccountToken:
              audience: https://api.anthropic.com
              expirationSeconds: 600
              path: token
  containers:
    - name: app
      image: your-registry/inference-worker:latest
      volumeMounts:
        - name: anthropic-token
          mountPath: /var/run/secrets/anthropic.com
          readOnly: true
```

`serviceAccountName` ties the Pod to the ServiceAccount. The projected volume `anthropic-token` holds a token for the Claude API audience with a 600-second expiration. The container mounts that volume read-only, so the token appears at `/var/run/secrets/anthropic.com/token`. The container's environment also needs that path in `ANTHROPIC_IDENTITY_TOKEN_FILE`, along with the federation IDs.